# The limits of web search in the Claude apps

Web search is the feature through which Claude invokes a search tool and grounds its answer in live web content. It is offered with a set of models that includes Fable 5.2, Opus 5.5, Sonnet 4.6 and Haiku 4.5, and on Team and Enterprise plans it requires an Owner or Primary Owner to enable it for the workspace. Several practical limits come with it.

Two of them concern reliability and speed. Whether search is available at a given moment may depend on connectivity. How long a search lasts may depend on the complexity of the query, which means that users should not expect the same wait for every question.

A third concerns location. Some requests call for localized results, meaning an answer that depends on where the person is. With these models, Claude may draw on the user's location when it handles such a request, and that location is inferred from the user's IP address.

The last is cost in usage. Web search consumes part of a user's usage limits, and web fetch does as well. Web fetch is the companion capability, active when "Web search" is toggled on, that reads the full content of a page from a URL the user supplies. The effect matters on free accounts, whose limits reset every five hours. Asking for a summary of a linked 10,000-word article brings the whole text into Claude's context window and uses substantially more of that window than a regular search query does.